**Docker Compose versus the Kubernetes server chart: credential delivery**

Docker Compose and Kubernetes installs of a self-hosted Claude Managed Agents server receive a cloud provider's credential in different ways. With Docker Compose, you pass each variable and each file to the server. The Kubernetes server chart passes no AWS, Google Cloud, or Azure variables, so a Kubernetes install uses the workload identity of your cloud.